One request from a weather app team's setup tool fails with `404`, another with `400`. Both were trying to tell Claude where to run its work for a Slack channel.

The setting involved is `environment_id` in the Claude Tag API (beta, Claude Enterprise organizations only), which controls where sessions run. It accepts two kinds of ID: an active environment, prefixed `env_`, or a self-hosted runner pool, prefixed `ccpool_`. The two errors point to different causes:

- `404`: the organization doesn't have that environment or pool.
- `400`: the environment is archived.

The fix is to send the ID of an active environment or a pool that the organization has. A restricted pool follows separate rules. Among channel, workspace and the organization's Slack defaults, the nearest level's value applies, and it is `null` when none sets one.